A setup script that provisions a reusable coding helper on `claude-opus-5-6` has to say what the agent is called, which model runs it, what its system prompt is and which tools it gets. In Claude Managed Agents these settings sit on a versioned agent object. The PHP SDK (1.0.0 or later) builds that object with `$client->beta->agents->create()`.

```php
$toolset = BetaManagedAgentsAgentToolset20260401Params::with(
    defaultConfig: BetaManagedAgentsAgentToolsetDefaultConfigParams::with(
        permissionPolicy: BetaManagedAgentsAutoPolicy::with(),
    ),
    configs: [
        BetaManagedAgentsWebFetchToolConfigParams::with(enabled: false),
        BetaManagedAgentsWebSearchToolConfigParams::with(enabled: false),
    ],
);

$agent = $client->beta->agents->create(
    name: 'Coding Assistant',
    model: 'claude-opus-5-6',
    system: 'You are a helpful coding assistant.',
    tools: [$toolset],
);
```